**Q: Solo question before I plan anything: is self-hosted Claude Managed Agents open to anyone with an account, or is there a gate?**

Access is by request. To get self-hosted Claude Managed Agents, contact your Anthropic account team and ask for it.

You may not need to ask if you're a member of a Claude Console organization that already has access. In that case, sign in to the Claude Console at https://platform.claude.com and switch to that organization. If you belong to several organizations, make sure the one you switch to is the one that has access.